# Textbook passage: the conditions and limits of HIPAA readiness on Microsoft Foundry

HIPAA readiness is the Anthropic data handling arrangement meant for organizations that handle protected health information (PHI). It stands on its own: an organization using it with Claude in Microsoft Foundry doesn't also need legacy zero data retention (Legacy ZDR).

Eligibility is conditional. Claude in Microsoft Foundry counts as an eligible service only when the customer has the required pieces in place. The first is contractual, a Business Associate Agreement (BAA) with Anthropic. The second is the HIPAA configuration, which must be enabled on the Azure subscription. A third depends on where the deployment is hosted. Foundry offers two hosting options, Hosted on Azure and Hosted on Anthropic, and deployments hosted on Azure also call for a BAA with Microsoft. A customer with such a deployment therefore holds two BAAs, one with each company.

The request for the HIPAA configuration goes through the Anthropic account team. The HIPAA Implementation Guide, found at https://trust.anthropic.com/resources, sets out the requirements and lists which features are covered.

Meeting the conditions doesn't bring every kind of use into scope. Claude Code through Microsoft Foundry is not covered by HIPAA readiness, and PHI has to be kept out of those sessions even when the agreements and the configuration are in place. HIPAA readiness has further exclusions beyond Claude Code, and the time to check them is before any PHI is sent.